Before a meeting, a Model Context Protocol (MCP) maintainer who follows a dozen proposals opens each file in turn, notes its stage and copies it into a private spreadsheet. The spreadsheet is out of date within a week.

Pull request labels address this chore. SEP-1850, the MCP process proposal created 2025-11-20 and now a Final historical record, adds labels such as `draft`, `in-review`, `accepted` and `final` alongside the `Status` field inside each SEP, MCP's proposal file. Labels let her filter proposals by status without opening any file, show each proposal's state directly in pull request lists, and work with GitHub's search and filter features. Reducing friction for maintainers who manage multiple SEPs is one of the stated aims.

She filters pull requests by the `in-review` label instead. The labels complement the markdown field, which remains the canonical record.